**Do built-in model constants need configuring?**

*I just started with Claude for Foundation Models and saw a `capabilities` initializer. What's in there, and do I have to fill it out for `.sonnet5`?*

You can skip it for `.sonnet5` (Claude Sonnet 5) and every other compiled-in constant, because those arrive with the right capabilities:

```swift
ClaudeLanguageModel(name: .sonnet5, auth: auth)
```

A capability is a statement of what a model accepts. Each `ClaudeModel` in this beta Swift package for the OS 27 betas covers five areas: sampling parameters, effort levels, adaptive thinking, structured output and image input. The package reads them to choose request fields, since a rejected field is a hard error. You write capabilities by hand only for a model ID that has no constant.